The outreach-composer skill in Anthropic's Small Business plugin gives two instructions about the referrer, the person who made the connection, in a referral sequence. The first is "Name the referrer in the first line," because burying the name in paragraph two wastes the only real advantage the sequence has. The second is to confirm before sending that the referrer is happy to be named. The skill warns that using someone's name without asking can cost the business owner a relationship worth more than the deal.